The IT director of a city clerk's office retired, and the directory team disabled his account, yet he remains active in Claude for Government. He was the organization's only Primary Owner.

Provisioning will not deactivate or demote a Primary Owner. To deactivate one, follow these steps:

1. If the person is the only Primary Owner, make someone else Primary Owner on the **Users** page.
2. Change the departing person's role on the Users page.
3. Have the directory send or resend the deactivation.

Two other cases can produce the same symptom. Provisioning will not deactivate the tenant's only active tenant administrator, and it can refuse to deactivate a user whose account is not yet linked to the directory. If the director's account stays active after these steps, those are the conditions to check.